The two-person security team at a design agency wants to ask simple questions about Claude Enterprise, such as which accounts hold more access than they need and which belong to nobody. Neither has time to cross-check exports against the identity system by hand.

Sola Security lets them ask in ordinary words. It connects to the Claude Compliance API, Anthropic's interface for security platforms, and brings Claude Enterprise activity, user access, and conversation data into Sola's AI-powered security platform. There the team can query the Claude environment in plain language, correlate it with identity tools, and surface governance risks like overprivileged users and orphaned accounts.

First, the Primary Owner enables the Compliance API from Organization settings > API, which no one else can do. With an access key from the same page, the team follows the Sola Security setup guide.